**Can other models skip the EFS bucket on Bedrock like Claude Opus 5.6?**

*AWS confirmed zero data retention is on for Claude Opus 5.6, so we run it on Amazon Bedrock without an S3 bucket for Enterprise Frontier Safeguards. We're adding a second Claude model next sprint. I figure the same logic carries over?*

Don't count on it. The no-bucket exception for Enterprise Frontier Safeguards (EFS) concerns Claude Opus 5.6, once AWS has confirmed zero data retention for that model. It shouldn't be assumed for any other model. Ask AWS about the second model before you use it without a bucket. Ordinarily, EFS on Bedrock (in beta) is live only after you connect your own Amazon S3 bucket.